Checking documents against policy is a job that a participant in Anthropic's agent-sdk-workshop can give to an agent by pairing a tool category with a sub-agent. The suggested combination is `knowledge` together with the sub-agent named `verifier`. This design is called a compliance review agent, and it is offered as a starting idea in the Freeform breakout, the exercise that provides the full component library with nothing pre-configured.